# Self-test: Claude Code 2.1.233 or 2.1.234?

Decide whether each statement is true, then read the answer. Claude Code 2.1.233 was released on August 14, 2026, and 2.1.234 on August 17, 2026.

**1. The `--worktree` flag gained support for GitLab merge request URLs in 2.1.234.**
False. The support came in 2.1.233, and it reached the `claude agents` view too, which shows merge requests in the form `!N`.

**2. The 2.1.232 Bash permission change for `< file` input redirections survived into 2.1.233.**
False. Version 2.1.233 reverted it, along with the change for Cygwin-style symlinks on Windows. A narrower version was promised for a later release.

**3. On Windows, 2.1.233 fixed auto mode's repeated requests for manual approval on ordinary commands.**
True. The affected Bash commands had the form `cd <dir> && <command> > file`, and the problem was a regression from 2.1.232.

**4. The built-in `claude-api` skill cost about 200k+ tokens of context to load in 2.1.234.**
False. That was the earlier figure. Version 2.1.234 lowered it to about 25k tokens, because the skill's reference docs began loading on demand.

**5. After 2.1.234, pressing Esc in fullscreen mode removes the highlight from text selected with the mouse.**
False. The release stopped Esc from clearing a mouse text selection, so the highlight remains.

**6. That Esc change left interrupting intact.**
True. In fullscreen mode the key continued to interrupt or dismiss as usual.